Before signing off a release, QA lead Hana reads up on the Zoom component in her studio's Unreal app. The changelog link points to one story and the reference link to another, and she cannot tell which to believe.

The Zoom plugin in Anthropic's knowledge-work-plugins repository names this problem "packaging contradictions" in its "Unreal Common Issues" guide for the Zoom Meeting SDK. Its advice applies when changelog or reference links look inconsistent: "trust runtime behavior + validated wrapper docs + controlled test matrix."

Those are three kinds of evidence used together. Runtime behavior is what the SDK does when the app runs. Validated wrapper docs are the checked documentation for the SDK's Unreal wrapper. A controlled test matrix is a planned set of test combinations. Hana bases her decision on these three and stops trying to settle it from the conflicting links.